# Design review: a data loss prevention workflow that deletes through the Compliance API

**Proposal.** A job enforces data loss prevention rules by calling a Claude Compliance API `DELETE` endpoint on matching content. The draft has two further ideas: fetch the content later if anyone asks for it, and add a nightly mirror of all Compliance API data as a safety net.

**Finding 1: the archive step is missing.** A hard-delete through the Compliance API is permanent. The caller of the `DELETE` endpoint controls it, the content is not retained, and no recovery window follows. The order of operations should be:

1. Retrieve the target content.
2. Write it to the organization's archive.
3. Issue the delete.

**Finding 2: "fetch it later" fails in other cases too.** Chat and file content is kept according to the organization's claude.ai retention policy. Once that policy removes an item, or someone deletes it, the API cannot return it. If the policy is shorter than the eDiscovery horizon, export chat and file content before the window expires. If content must be retained after deletion, for example under a legal hold, export chat, file, artifact and remote session content as it is ingested.

**Finding 3: a blanket mirror is the wrong remedy.** Direct API retrieval without a parallel copy is the right default. An archive is justified in these cases:

- an audit or legal-hold horizon beyond 6 years for activity metadata or local session transcripts,
- a content policy shorter than the eDiscovery horizon,
- local transcripts that must outlast a finite custom retention period,
- content that must be retained after deletion,
- Claude Tag session transcripts that must be kept,
- content that a workflow might hard-delete.

**Outcome.** Approve once the archive step precedes the delete. Limit copies to data covered by the list above.